**Q: I'm a first-time founder and mostly care about researching the people who write checks. Does the Specter plugin for Claude have anything aimed at investors specifically?**

It does. The Specter plugin includes three tools with the `get_investor_` prefix: `get_investor_profile`, `get_investor_funding_rounds` and `get_investor_interest_signals`. There is also a lookup tool named `find_investor`. Investors are one of the three subjects, with companies and founders, that Specter says you can discover and research directly in Claude using its proprietary data and live signals. Specter's Claude marketplace listing also says the plugin helps users spot emerging investor interest, and that you describe what you are looking for in plain English.